Zoom Webhooks, WebSockets and the Meeting SDK are each authorized differently, according to the partner-built Zoom plugin's guide "Retrieve Meeting Details and Subscribe to Events". Webhooks require an event subscription in the app config. WebSockets require Server-to-Server OAuth together with an event subscription. The Meeting SDK, used for client-side in-meeting events, requires an SDK Key/Secret plus signature generation.